Requests to `/v1/messages` are the ones covered by the data handling status of Claude's thinking between tool calls. Two statuses are given for that endpoint: HIPAA is marked eligible, and zero data retention is marked eligible with restrictions applying to Covered Models. On Claude Platform, the feature that holds both is named interleaved thinking.